**Upgrading the Claude SDK won't add `cost_report`**

*If I bump my Claude SDK to the latest version, I'll get methods for `usage_report` and `cost_report`, right?*

No. Those two endpoints serve Claude Platform's Usage & Cost Reports, which are marked legacy. The SDKs do not include them, so they are curl-only. Availability also needs checking: `https://platform.claude.com/docs/en/manage-claude/usage-cost-api.md` describes the endpoints and says which platforms offer them, so confirm yours is covered. Claude Platform also has a Usage and Cost Analytics API, which uses a beta header; its page at `https://platform.claude.com/docs/en/manage-claude/usage-cost-analytics-api.md` includes a migration table from the legacy reports.